# Stories, webhooks and audit log events in Asana compared

The asana-api skill's reference, in Anthropic's claude-tag-plugins repository, lists three parts of the Asana REST API that report activity.

| | Stories | Webhooks | Audit log events |
|---|---|---|---|
| Scope | One task | A watched resource | An organization |
| Entry point | `GET /tasks/{task_gid}/stories` | `POST /webhooks` | `GET /workspaces/{workspace_gid}/audit_log_events` |
| Delivery | Offset-paginated reads | Asana sends to your URL | Streamed via `next_page` |

Stories are a task's comments and system activity, and each has a `type` of `comment` or `system`. Callers can write only the first kind: a `POST` to the same path with `text` or `html_text` creates a comment and returns `201`. `PUT /stories/{story_gid}` edits your own comment, and `DELETE` on that path removes it.

A webhook is created from a `resource` (the `gid`, or string identifier, to watch), a `target` (your HTTPS URL) and optional `filters`. Asana first sends the target a handshake `POST` with an `X-Hook-Secret` header, which must be echoed back with `200`. Later deliveries carry `X-Hook-Signature`, an HMAC-SHA256 of the body.

The audit trail is an Enterprise feature. It accepts `start_at`, `end_at`, `event_type`, `actor_type`, `actor_gid` and `resource_gid`, and it keeps streaming through `next_page` even when momentarily empty.

For reads, collection GETs page with `limit` (1-100) and an opaque `offset` from `next_page`, though search does not paginate. API calls fall under rate limits per workspace + token: 150/min free, 1500/min paid, 60/min for search, plus a cost-based limiter. A `429` includes `Retry-After`.